Tomasz, who builds a subtitle generator for a film distributor, can see the nightly batch job working, yet its key is absent from his inventory. His script queries the Claude Platform Admin API once per workspace ID. He added the default workspace as a catch-all, and the key still didn't turn up.

That result is expected if the key is scoped to the organization, meaning that it can work in several workspaces. `client.organization.api_keys.list` returns no such key under any `workspace_id` filter. The default workspace's ID is no exception: it yields only the keys scoped to the default workspace.

The fix is one unfiltered call in the Python SDK:

```python
import anthropic

client = anthropic.Anthropic()

for api_key in client.organization.api_keys.list(limit=10):
    print(api_key.id, api_key.name, api_key.scope)
```

Without `workspace_id`, the list holds every Developer API key that his credential is able to list.